**Worked Example: Four Leads Under a Custom ICP**

A business owner running the lead-triage skill from Anthropic's Small Business plugin says, "focus on SaaS, 10–100 employees." That statement is a custom ideal customer profile (ICP). The skill tells Claude to use it in place of the default profile for this session only.

Four hypothetical HubSpot leads are then scored. Company fit comes first. Lead A is a SaaS company with 40 employees, so industry and size both match, for 25 points. Lead B has 60 employees and an unknown industry, and a size-only match earns 15. Lead C is a SaaS company of unknown size, and an industry-only match earns 12. For Lead D both attributes are unknown, which earns 5, the same score as a company matching on neither.

The recency penalty is subtracted from the composite according to last activity: −25 for under 24 hours ago, −10 for 1–3 days ago, −5 for 4–7 days ago, and 0 for more than 7 days ago. With assumed engagement and urgency scores, the totals are:

| Lead | Fit | Engagement | Urgency | Last activity | Penalty | Composite |
|---|---|---|---|---|---|---|
| A | 25 | 15 | 10 | 2 days ago | −10 | 40 |
| B | 15 | 0 | 5 | 10 days ago | 0 | 20 |
| C | 12 | 5 | 10 | 5 days ago | −5 | 22 |
| D | 5 | 15 | 10 | 6 hours ago | −25 | 5 |

Before showing a ranking, Claude is to compare the top and bottom composites. The gap here is 35, so the scores have separated the leads. Had it been under 10 points, the scoring model would have separated nothing, and Claude would be expected to say plainly that the CRM holds no logged emails, calls or site visits for these leads.